Where does the Claude API key live once self-hosted Claude Managed Agents is on Kubernetes? It is stored as `ANTHROPIC_API_KEY` in the Secret `cma-server-upstream`. The database password is stored as `PGPASSWORD` in `cma-server-db`. The remaining two values are generated with OpenSSL: `openssl rand -hex 32` yields `CMA_SERVER__API_KEY`, and `openssl rand -base64 32` yields `CMA_STORE__CREDENTIALS_ENCRYPTION_KEY`, both kept in `cma-server-keys`. All three Secrets belong to the namespace `cma-server`.